**Why do my Claude Enterprise member writes return 400 under SSO?**

*Scopes look right. We use single sign-on with an identity provider. Invites, role changes, removals: which should I expect to fail?*

The Admin API answers 400 for whichever operation your identity provider controls. Match your setup against these three cases:

| Identity provider's job | Setup | Operation returning 400 |
| --- | --- | --- |
| Provisions users automatically | JIT or SCIM | Creating an invite |
| Manages roles | Advanced SSO or advanced SCIM provisioning | Updating a role |
| Manages membership | SCIM provisioning | Removing a member |

An organization on SCIM provisioning, for example, gets 400 both when it creates invites and when it removes members. Reads from your Claude Enterprise organization are unaffected in any of these setups, and so is signing a member out everywhere.